Hana, a researcher, runs several Claude Code sessions for different analysis scripts. When a desktop alert says only that Claude is waiting, she has to hunt through terminal windows to learn which session needs her and why.

The Boolean global config key `showNotificationPreviews` decides whether desktop notifications from the terminal preview the conversation. With `true`, the default, a notification can show the session's name and the start of Claude's reply or question. With `false`, it shows a generic message such as `Claude is waiting for your input`.

The key requires Claude Code v2.1.348 or later, and previews are rolling out gradually, so Hana should check her version and may need to wait for the rollout. The key goes in `~/.claude.json`; Claude Code ignores it in `settings.json`.

```json
{
  "showNotificationPreviews": true
}
```